**Q: When a Managed Agents session goes idle, can my Java code see that a refusal was the cause? Also, I'm trying MCP tunnels and can't work out where the relay token comes from.**

A: Version 2.67.0 of the Anthropic Java SDK, released on 2026-09-30, addressed both. It added a refusal stop reason and `stop_details` to session idle events in Claude Managed Agents, and it added repository error types to Managed Agents session errors.

MCP (Model Context Protocol) tunnels were a beta feature in that release. The Tunnel object gained a read-only `transport` object, and the one-time relay `token` began to be returned in the create response, so read it from the response when you create the tunnel.